Chartography cost figures from Anthropic price each chart as a customer who runs a Claude Managed Agents agent routinely would be billed. Under that assumption, a chart's first request reads the agent's shared system prompt and tools from the prompt cache, as occurs when another session of the same agent ran in the previous 5 minutes. A chart run on its own adds about $0.03 USD with Claude Opus 5 or Claude Opus 5.5, and about $0.12 USD with Claude Fable 5.1. Sandbox time is left out; in the August 2026 runs it added under 1%.